**Merge into existing for projects already imported from Claude for Government Web**

**Merge into existing** keeps each project once when the Claude for Government Web import has already brought some of an export zip file's projects to the computer. Claude Desktop lists those projects in a dialog after you click **Import as my own**, and your answer covers every project listed. Where a file or the instructions differ, the zip file's version goes in a `From the imported file` folder inside the project's folder.